Managed settings are organization-level Claude Code settings that override both project settings and user settings, and they apply to Claude Code sessions in Claude Desktop. On Team or Enterprise plans, administrators set the keys in the organization's managed settings file or push them remotely through the admin console. Some keys have their own delivery rule: `sshHostCommands` is ignored in server-managed settings, and `managedMcpServers` arrives through Desktop's device management policy or a Claude apps gateway policy.